**How to collect every container and execution `file_id` from a Claude Messages API response**

Several content blocks in a `POST /v1/messages` response carry a `file_id`, at different depths. These steps gather them from the parsed JSON.

1. **Take uploads from the top level.** A `container_upload` block represents a file uploaded to the container. Its `file_id` sits directly on the block.
2. **Open code execution results.** Inside a `code_execution_tool_result` block, a `code_execution_result` lists `code_execution_output` blocks in its `content` array, each with a `file_id`. The same object has `stdout`, `stderr` and a numeric `return_code`.
3. **Include the encrypted variant.** If Claude's Python code called the web search tool, the API sends `encrypted_code_execution_result` where `code_execution_result` would have been. Its standard output is encrypted and named `encrypted_stdout`, but `stderr`, `return_code` and the `code_execution_output` array are still there. A filter on the plain type alone would miss these files.
4. **Open bash results.** A `bash_code_execution_tool_result` block has a `tool_use_id` and contains either a `bash_code_execution_result` or a `bash_code_execution_tool_result_error`. The result has `stdout`, `stderr`, `return_code` and a `content` array of `bash_code_execution_output` blocks with `file_id`.
5. **Skip errors.** The error objects of these two tools have no output array.

```python
WITH_FILES = {"code_execution_result",
              "encrypted_code_execution_result",
              "bash_code_execution_result"}

def file_ids(message):
    ids = []
    for block in message["content"]:
        if block["type"] == "container_upload":
            ids.append(block["file_id"])
        elif block["type"] in ("code_execution_tool_result",
                               "bash_code_execution_tool_result"):
            inner = block["content"]
            if inner["type"] in WITH_FILES:
                ids += [out["file_id"] for out in inner["content"]]
    return ids
```